Mei's approval script returns `allow` for `tail` commands, yet when Claude Code starts one through the Monitor tool, the approval has no effect. Her `PreToolUse` hook uses the matcher `Bash`. From v2.1.314 such a hook does run on Monitor's shell commands, but its `allow` and `updatedInput` (rewritten input) do nothing there.

To allow or rewrite a Monitor command, two settings must agree. The matcher has to include Monitor, as `Bash|Monitor` or `.*` do, or be omitted. The handler's `if` filter has to be absent or name Monitor, as in `Monitor(tail *)`, which follows Bash command matching.

```json
{
  "hooks": {
    "PreToolUse": [
      {
        "matcher": "Bash|Monitor",
        "hooks": [
          {
            "type": "command",
            "if": "Monitor(tail *)",
            "command": "/path/to/approve-tail.sh"
          }
        ]
      }
    ]
  }
}
```

The hook then receives the Monitor call's own input, and both `allow` and `updatedInput` apply.